**Q: For `anthropic_beta_claude_tag_slack_channels` in the Anthropic Terraform provider, I just pass the `id` of the workspace object as the workspace argument, right?**

No, that is the wrong identifier. The argument is `slack_workspace_id` (String), and it takes Slack's own identifier for the workspace, the value that appears in a channel object as `slack.workspace_id`. The workspace object's `id` is a different value and is not what this argument expects. Slack's workspace identifiers start with `T`, such as `T0123ABCD`.

```hcl
data "anthropic_beta_claude_tag_slack_channels" "channels" {
  slack_workspace_id = "T0123ABCD"
}
```

That block is a complete data source declaration, because `slack_workspace_id` is the only required argument. The rest (`betas`, `include_inherited`, `max_items` and `slack_channel_id`) are optional.